`google-ads-creative-landing-pages` is a skill in Google Ads Optimizer, which Automations.app offers as a plugin in the Claude marketplace. It has three functions. The skill reviews the relevance of Google Ads Search ads, drafts concepts for responsive search ads, and diagnoses post-click friction, meaning the friction that arises after someone clicks an ad.